Claude's Microsoft 365 connector gained write tools without any change to how it reads and searches: those two functions stayed as they were. The new write ability also does not extend to every Microsoft service. Microsoft Teams is still read-only through the connector, while Claude can act on email, calendar events, mailbox settings and files in OneDrive and SharePoint when write tools are on.